Three problems during workspace creation call for a message to the Anthropic account team: the card can't be selected, the bucket can't be selected, or the Claude Console never completes the workspace. They can come up when a Legacy Zero Data Retention (ZDR) organization on Claude Platform on AWS, its bucket already through **Test setup**, makes a new workspace and picks that bucket under both storage settings. The workspace has to be new because existing **Legacy ZDR** workspaces can't take the card, which is labeled **Enterprise Frontier Safeguards** and belongs to the beta feature of that name.